# How a Claude Code hook exchanges data with Claude Code

A hook is a user-defined shell command that Claude Code runs at a specific point in its lifecycle, called an event. Four channels connect the two sides: stdin, stdout, stderr and the exit code. Claude Code writes a JSON description of the event to the script's stdin. The script reads it, performs its task, and answers by writing to stdout or stderr and exiting with a particular code.

Some input fields arrive with every event. `session_id` uniquely identifies the session, and `cwd` holds the working directory at the moment the event fired. On top of these, each event type supplies its own data: a `UserPromptSubmit` hook is given the `prompt` text, while a `SessionStart` hook is given a `source` whose value is `startup`, `resume`, `clear`, `compact` or `fork`.

`PreToolUse` fires before a tool call executes. When Claude is about to run `npm test` with the Bash tool, the hook reads this on stdin:

```json
{
  "session_id": "abc123",
  "cwd": "/Users/sarah/myproject",
  "hook_event_name": "PreToolUse",
  "tool_name": "Bash",
  "tool_input": {
    "command": "npm test"
  }
}
```

Here `hook_event_name` names the triggering event, `tool_name` names the tool that Claude is about to use, and `tool_input` carries the arguments that Claude passed to it. For Bash, the shell command sits in `tool_input.command`.

A script that inspects this input and finds nothing wrong exits 0. That code means "no objection", which is different from approval. After a `PreToolUse` hook exits 0, Claude Code still sends the tool call through its normal permission flow.